# Three jobs for POST in the Claude Platform Organization API

In the Claude Platform Organization API, the `POST` method can update, act or create, depending on the path. Compliance Settings, spend limit increase requests and Plugins each show one of these uses, and each pairs it with `GET` for reading.

## Updating: Compliance Settings

An organization's Compliance Settings live at one path with no ID in it. The method alone separates the two operations: `GET` retrieves the settings and `POST` updates them.

```
GET /v1/organizations/compliance_settings
POST /v1/organizations/compliance_settings
```

## Acting: spend limit increase requests

Here `POST` carries out a decision named in the last path segment. A pending request is approved through `/approve` or denied through `/deny`.

```
POST /v1/organizations/spend_limit_increase_requests/{spend_limit_increase_request_id}/approve
POST /v1/organizations/spend_limit_increase_requests/{spend_limit_increase_request_id}/deny
```

Reading uses the shorter paths. `GET /v1/organizations/spend_limit_increase_requests` lists requests ordered most recent first, and `GET /v1/organizations/spend_limit_increase_requests/{spend_limit_increase_request_id}` retrieves a single one.

## Creating: Plugins

A `POST` to the collection path, without an ID, makes something new. Create Plugin takes an upload of a version's files and produces an organization-owned Plugin along with its first version. Get Plugin then retrieves a Plugin by its ID.

```
POST /v1/organizations/plugins
GET /v1/organizations/plugins/{plugin_id}
```

The path tells the three uses apart: a settings path for the update, an ID followed by a verb for the action, and the bare collection path for creation.